When a user already knows which document Claude should work from, there's no need to rely on Claude's own search of Drive. The user can select the file and attach it to a conversation. If all the chats in a private project need it, the file can go into that project's knowledge. The selection is made in the picker that comes with the Google Drive connector, which shows Google Docs, Sheets, and Slides.